**Quick one about the Claude API: first model declined, backup model replied, user sends a follow-up. Where do I send it?**

Send it to the backup. After a refusal and a fallback (a retry of the declined request on another model), the conversation should remain with whichever model produced the answer. Say you requested Claude Sonnet 5.6, it declined, and `claude-sonnet-5-5` replied. The follow-up belongs on `claude-sonnet-5-5`.

You only have to arrange this yourself when your own code performs the retry. Server-side fallback keeps the conversation in place through sticky routing, and client-side fallback does the same through its fallback state.